**After an "on-demand throughput isn't supported" error on Bedrock**

A Claude request to Amazon Bedrock that carries a bare base model ID, such as `anthropic.claude-opus-5`, fails in most AWS regions with an HTTP 400 error that tells you to retry with the ID or ARN of an inference profile. You then need to know which profile IDs your region lets you call. The AWS CLI prints them. For an application running from `us-east-1`, the command is:

```bash
aws bedrock list-inference-profiles --region us-east-1
```

Change the region value to match wherever your requests originate.